A segment whose script needs about 7 seconds can be generated at 7 seconds rather than padded to 10, because there is no 5/10/15 rounding: every whole number in the range `4..15` is valid, as is `auto`. The QuickDesign skill (quickdesign plugin, anthropics/claude-plugins-community) therefore asks for the tightest fit per segment. Frame shape can be `21:9`, `16:9`, `4:3`, `1:1`, `3:4` or `9:16`. The skill reports these duration and aspect options for Seedance 2.0 Reference-to-Video, known as R2V.